**Self-check: what does the Anthropic Java SDK do when you configure nothing?**

Answer each item, then read the explanation.

**1. No proxy is set on the client builder. Which proxy settings apply?**
The JVM's own. A setting such as `-Dhttps.proxyHost` is used by the Claude API client by default.

**2. The builder calls none of the HTTPS/SSL methods shown here. Is that an oversight?**

```java
AnthropicClient client = AnthropicOkHttpClient.builder()
    .fromEnv()
    .sslSocketFactory(yourSSLSocketFactory)
    .trustManager(yourTrustManager)
    .hostnameVerifier(yourHostnameVerifier)
    .build();
```

Usually not. Most applications should leave these three methods uncalled and rely on the system defaults, because custom implementations can lose special optimizations that the defaults include.

**3. A `JsonValue`, the SDK's type for an arbitrary JSON value, is passed a `JsonValue.Visitor` through `accept()`. The visitor overrides only `visitNull`, and the value is an array. What happens?**
The unimplemented `visitArray` delegates to `visitDefault`, which throws. The same fallback applies to `visitBoolean`, `visitNumber`, `visitMissing`, `visitString` and `visitObject` when they are not implemented. Overriding `visitDefault` changes that outcome.

**4. Is the default HTTP client a fixed part of the SDK?**
No. The SDK is made of three artifacts: `anthropic-java-core`, `anthropic-java-client-okhttp` and `anthropic-java`. This arrangement allows a project to replace the default HTTP client without bringing in dependencies that it does not need.

**5. Which of the three is free of OkHttp?**
`anthropic-java-core`. It holds the core SDK logic and exposes `AnthropicClient`, `AnthropicClientAsync` and their implementation classes, all able to work with any HTTP client.